**We have an older prompt that writes the first few characters of Claude's answer for it. If I add a JSON schema, can that head start stay?**

It has to go. Writing the beginning of Claude's reply yourself is called message prefilling, and it is incompatible with JSON outputs, the structured outputs feature that takes a schema in `output_config.format`. A Claude API request that uses JSON outputs can't include a prefilled response.

With the schema in place, Claude returns JSON that follows it in the response's text content block, so the schema now describes the shape that you want. Delete the prefill, keep `output_config.format`, and check the stop reason before parsing, because a refusal or the token limit can end a response early.